**Can pr-review-crew run on Claude Managed Agents? Anything extra to install?**

It can. To run the claude-quickstarts pull request review crew on Claude Managed Agents, set `CREW_RUNTIME=managed`. You also need to install `ripgrep`, because the search tools in that runtime use it.

This option runs the same crew with the model loop on Claude Managed Agents. It is an adapter: every tool still runs in your own job, so the default setup still applies, including Linux, Python 3.11 or later, git, an Anthropic API key and `bubblewrap`.